**Sizing a prompt before sending it to Claude from Python**

Articles on a board-game wiki range from two lines to sprawling rules compendiums. The wiki's summarizer should learn how large an article is before it asks Claude for a summary, but right now the developer only finds out from the reply, after the work is done.

The Anthropic Python SDK can count tokens ahead of a request. Call `client.messages.count_tokens()` with a `model` and the `messages` you plan to send, then read `input_tokens` on the object it returns:

```python
from anthropic import Anthropic

client = Anthropic()

count = client.messages.count_tokens(
    model="claude-opus-5-6",
    messages=[{"role": "user", "content": "Hello, world"}],
)
print(count.input_tokens)  # 10
```

In the summarizer, the article text replaces `"Hello, world"`, and the code decides from `count.input_tokens` whether to send the article whole or split it. The exact figures for a request that has finished are in the response's `usage` property instead.